**Who can change spend limits and view Logs metadata on Claude Platform on AWS**

Spend limits on Claude Platform on AWS, both the organization's and each workspace's, are among the settings outside IAM that can be changed from a Claude Console session. Request metadata is visible in the Console too, on the **Logs** page. Of the two Console roles, Admin and Developer, the one that brings both of these abilities is the Admin role.